After moving her C# Model Context Protocol (MCP) server to opaque tokens, Hana, a developer at a print shop, sees two symptoms. Login-service outages look like bad tokens, and refusals arrive without the header that tells clients what to do next.

Both come from the `AddOAuth2Introspection` handler in the `Duende.AspNetCore.Authentication.OAuth2Introspection` package, which validates tokens by asking the authorization server.

The handler answers an introspection failure with a `401`, the same as an inactive token, and a `401` makes the client sign the user in again. In `OnAuthenticationFailed`, Hana should check `context.Error` and throw unless the token is inactive, so the client gets a `500`.

The handler also has no `OnChallenge` or `OnForbidden` event, and its `401` has no `WWW-Authenticate` header. She should write the `401` and `403` challenges elsewhere, such as in an `IAuthorizationMiddlewareResultHandler`.